A machine learning engineer at a logistics firm reaches Claude through Google Cloud (Anthropic managed) and needs to retag a Workspace after her team changed its name. She signs in with `gcloud` and wants to know which address to call. On this platform, the beta Update Workspace endpoint sits behind `claude.googleapis.com`, under her project's `locations/global/claudeOrganization/invoke` path:

```bash
curl https://claude.googleapis.com/v1/projects/$ANTHROPIC_GOOGLE_CLOUD_PROJECT/locations/global/claudeOrganization/invoke/v1/organizations/workspaces/$WORKSPACE_ID \
    -H 'Content-Type: application/json' \
    -H 'anthropic-version: 2026-10-21' \
    -H "Authorization: Bearer $(gcloud auth application-default print-access-token)" \
    -d '{"tags": {"env": "prod", "team": "platform"}}'
```

The bearer token is the output of `gcloud auth application-default print-access-token`. The POST request also sends `anthropic-version: 2026-10-21` and `Content-Type: application/json`. Tags are string key-value pairs, and their keys may not begin with `anthropic`.